**How do I detect in code that Claude wants to wait on an async tool?**

Treat it like any tool that your application runs. On the Claude API, with the wait tool declared and a model that supports async tools, the response has `stop_reason` set to `tool_use` and includes a block named `wait`:

```json
{ "type": "tool_use", "id": "toolu_02", "name": "wait", "input": { "timeout_seconds": 120 } }
```

Read `timeout_seconds` as optional. Claude sets it to limit this single wait, and the API takes no action on it, so the timing is up to your application. Also avoid depending on a preamble: text that Claude writes ahead of the `wait` call doesn't always arrive as a `text` block.